# Code review: the `research-agent` image for a Claude Agent SDK deployment

These are the nine build steps of the container image from the Claude Cookbook notebook "Hosting your agent" (May 22, 2026), which hosts a Python Claude Agent SDK research agent.

```dockerfile
FROM python:3.11-slim
RUN apt-get update \
 && apt-get install -y --no-install-recommends curl ca-certificates \
 && curl -fsSL https://deb.nodesource.com/setup_20.x | bash - \
 && apt-get install -y --no-install-recommends nodejs \
 && npm install -g @anthropic-ai/claude-code@2.1.140 \
 && apt-get purge -y curl \
 && apt-get autoremove -y \
 && rm -rf /var/lib/apt/lists/*
WORKDIR /app
COPY hosting/requirements.txt ./hosting/requirements.txt
RUN pip install --no-cache-dir -r hosting/requirements.txt
COPY research_agent/ ./research_agent/
COPY utils/ ./utils/
COPY hosting/server.py hosting/run_once.py hosting/entrypoint.sh ./hosting/
RUN chmod +x hosting/entrypoint.sh && touch hosting/__init__.py
```

**Two runtimes.** The base is a slim Python 3.11 image, yet the second step also adds Node.js through NodeSource's `setup_20.x` script. A container for an Agent SDK agent holds the agent code, the SDK and Node together.

**A fixed Claude Code version.** The global npm install names an exact release, 2.1.140, rather than leaving the version open. The same step removes `curl` after using it.

**Dependencies before code.** Only the requirements file is copied ahead of `pip install`. The agent package, the utilities and the three hosting scripts follow it, all under `/app`.

**Last step.** The entrypoint script becomes executable, and an empty `__init__.py` is created inside `hosting/`.

**Running it as a server.** For the hybrid tier (1b), where a long-lived HTTP server accepts follow-up prompts, one command performs this build and launches the container, leaving the agent reachable at `http://localhost:8000`:

```bash
cd hosting/docker && docker compose up --build -d
```